**A hook running twice on a self-hosted runner**

Seeing the same background hook run two times on a Claude Code self-hosted runner can mean that it is listed in two places. Since version 2.1.345, released December 10, 2026, a project's entry for a hook no longer kept the host's copy from running. Keeping a single entry avoids the duplicate: leave it either in the project or in the host's `settings.json`.